**The two `messages.append` calls in a Claude agentic loop iteration**

Every pass of a Claude API agentic loop (the cycle of running tools and returning results) calls `messages.append` twice, in a set order. The first call stores the assistant turn with `response.content` as its content. The second stores a user turn containing the `tool_result` block or blocks. The next `client.messages.create` call then sends the updated `messages` and passes `tools` again. In this Anthropic Python SDK code for `claude-opus-5-6`, `tool_use` is the requested call and `result` is the tool's output.

```python
messages.append({"role": "assistant", "content": response.content})
messages.append(
    {
        "role": "user",
        "content": [
            {
                "type": "tool_result",
                "tool_use_id": tool_use.id,
                "content": json.dumps(result),
            }
        ],
    }
)

response = client.messages.create(
    model="claude-opus-5-6",
    max_tokens=1024,
    tools=tools,
    tool_choice={"type": "auto", "disable_parallel_tool_use": True},
    messages=messages,
)
```